**Giving every developer the same security rules in Claude Code**

When an organization wants identical security review rules on all developer machines, across all repositories, device management is the delivery route. The administrator writes the rules once and pushes the file to `~/.claude/` on each machine. That directory is the user scope of the security-guidance plugin, the Claude Code plugin that checks Claude's code changes for vulnerabilities. It picks up `claude-security-guidance.md` (review guidance) or `security-patterns.yaml` (per-edit patterns) from there for any project on that machine.